Do two sessions that reference the same ID end up inside one container? In Claude Managed Agents (beta), they do not. Every session starts in a fresh Linux container that serves as its isolated sandbox. What the sessions have in common is the definition of how that sandbox is configured. The resource holding this definition is the environment, which you set up once and reuse by supplying its ID whenever a session begins.